**Verifying the Access Transparency transparency log is optional**

The Access Transparency transparency log (beta) is an append-only, cryptographically signed record of events that Anthropic maintains for your organization whether or not anyone verifies it. Verification is not required; it is how your organization checks the log for itself. An auditor can follow the same steps on a sample of events you hand over, provided the auditor has an API key with the Activity Feed scope.